**Can Claude make or retouch a picture?**

Creating a new image, editing an existing one, or manipulating a photo are all outside what Claude Sonnet 5.6 and the other Claude models can do. A product that needs a generated illustration or a retouched photograph will not get it from this capability. What the models do with images is analysis and interpretation, such as explaining how two supplied pictures differ. That understanding-only feature of the Claude API and claude.ai is called vision.